Claude API tracing widened its coverage in two places on December 16, 2026. The advisor tool was one: every call it makes to its model received an `anthropic.model_request` span, which records the advisor's model and token usage. Claude Managed Agents was the other, where compactions in sessions became covered by tracing as well.